**`claude_file_exported`**

`claude_file_exported` is a Compliance API activity type with two triggers. One is a file being exported from Claude to an external storage destination. The other is a person using a Claude app to download a file from the sandbox of a chat, whether their own chat or one shared with them. Several files downloaded at once count as one activity. An exception applies to a file downloaded by its file ID, which is recorded as `claude_file_viewed` instead.

```
GET /v1/compliance/activities?activity_types[]=claude_file_exported
```